**Worked example: a page with no matching deploy**

This hypothetical walk-through applies the `incident-triage-runbook` skill from the "Ship Your First Managed Agent" workshop in anthropics/cwc-workshops, where an SRE agent triages incidents on a fictional e-commerce stack. Suppose the cart service is paged for errors and the agent is handed an incident id.

**Step one.** The agent leaves the log closed and retrieves every deploy from the last 6 hours, as the runbook requires at the start.

**Step two.** It lays those timestamps against cart's `error_rate` and `p99_latency_ms`. Had one matched, the agent would state the gap, in the style of the runbook's sample "deploy 14:31, p99 moves 14:33". In this example none does.

**Step three.** With no deploy lining up, the runbook treats cart as a possible victim. The agent checks `db_pool_utilization` across checkout, cart, auth and inventory, and then turns to the upstream dependencies `db-primary`, `db-inventory` and `idp.internal`. It is looking for whatever moved first. Assume here that this turns out to be `db-primary`, and that the problem belongs to another page that fired.

**Step four.** The reply ends with the one-line root cause, with `db-primary` in the slot normally taken by a commit SHA. The lines above it are evidence only, and the agent keeps them brief because the detailed account goes into the postmortem document.

**Step five.** Since an incident id was supplied, the agent also saves a findings JSON file. Because cart is a victim of the other incident, `caused_by_incident` changes from the template's `null` to that page's id.